While comparing settings files with a colleague, a data engineer spots a mismatch. Her older file has an entry named `agents-md@builtin`, and his has `cc-plugin-agents-md@builtin`. She worries that her choice about reading `AGENTS.md` files stopped working when she updated Claude Code.

Both names refer to the same built-in plugin, the one behind the **Project instructions** setting that controls whether Claude Code reads `AGENTS.md` files. Its options live under the `pluginConfigs` key. Before Claude Code v2.1.285, the plugin's ID was `agents-md@builtin`. The current path to the setting is:

```
pluginConfigs["cc-plugin-agents-md@builtin"].options.instructionFiles
```

Later versions of Claude Code read a `pluginConfigs` entry under either ID. Her existing entry under `agents-md@builtin` is therefore still read after the update, and she doesn't have to rename it.